**Q: I'm new to CiteLLM. Once Claude gives me an answer from a long PDF, I assume I still have to scroll through the file to find the spot and confirm it?**

No, the CiteLLM connector for Claude is meant to remove that step. It shows answers with an interactive viewer, and clicking any answer jumps to that answer's source in the PDF, where the cited passage is highlighted. CiteLLM says this lets you verify the answer in seconds instead of searching the document yourself. The checking is still yours to do: you click the answer, read the highlighted passage on the cited page, and compare it with what Claude told you.